A progress bar reading "41 of 600" barely moves. A telecom's tower-site tool is summarizing its archive of ground leases with Claude Opus 5.6 through the Claude API, and its loop waits for each summary before sending the next lease.

The wait is expected: a long document with a large number of tokens might require up to a minute for Claude to summarize. At that upper figure, 600 sequential requests add up to ten hours.

For large document collections, the fix is to send API calls to Claude in parallel, so that several leases are in progress at once and the set completes in a reasonable timeframe. The degree of parallelism has a ceiling. Anthropic's rate limits determine the maximum number of API calls that can be performed in parallel, so the developer checks them before choosing how many requests to keep in flight.